Amara is building the keyboard layer for a library catalog automation that uses the computer toolset of the Claude Messages API. Moving down a long list means pressing the same arrow many times, and she wants to know how such a request is expressed and how large it can get. `ComputerKeyInput`, the input of the `key` action, presses a key or key combination on the keyboard. Its `text` string names the key or combination. Its `repeat` field, optional and nullable, gives the number of times to repeat the key press.

```json
{"text": "Down", "repeat": 12}
```

The default for `repeat` is 1, the minimum is 1 and the maximum is 100. Amara's code presses once when no count is given, and her tests treat 0 and 101 as out of range.